**How to roll out Cowork plugins as an admin (features announced February 24, 2026)**

Check access first. In Anthropic's February 24, 2026 release, company branding, provisioning, and MCP controls were made available to Team and Enterprise admins. All user experience updates for plugins went to every Cowork user.

1. **Open Customize.** This unified menu, new in that release, brings plugins, skills, and connectors together, so an admin can view and manage everything from a single place.

2. **Create the plugin.** Begin with a starter template or build from scratch. Claude leads the setup with questions and uses the answers to fit skills, commands, and connectors (MCPs) to the company.

3. **Choose the bundled connectors.** Connectors link Cowork to the tools that a team already uses. The update overhauled them with an improved directory, streamlined admin controls, and easier management of which connectors are bundled into plugins.

4. **Decide who gets which plugins.** Four controls arrived for this purpose: org-specific marketplaces, private GitHub repositories as plugin sources, per-user provisioning, and auto-install. The private GitHub repository option was in private beta at the time of the announcement.

5. **Tell users what changed.** Slash commands now launch with structured forms. Anthropic compares running a workflow such as "generate report" or "dashboard" to filling out a brief. Users also see company branding throughout Cowork, including a redesigned home experience tailored to their organization.

6. **Monitor the result.** Anthropic added OpenTelemetry support in the same update, which lets admins track usage, costs, and tool activity across their teams.